A marketing agency runs a product launch where everyone must sign up in advance. Its developer wants visitors to fill in one form on the campaign site and go straight into the embedded Zoom webinar.

For webinars that require registration, the Meeting SDK webinars reference in the Zoom plugin (Anthropic's knowledge-work-plugins repository) lays out three steps. The app registers the person through the Zoom API with a Bearer access token, reads `registrant_id` from the response as the registrant token, and hands that token to the Web SDK's `client.join()` as `tk`.

```javascript
const response = await axios.post(
  `https://api.zoom.us/v2/webinars/${webinarId}/registrants`,
  {
    email: 'attendee@example.com',
    first_name: 'John',
    last_name: 'Doe'
  },
  { headers: { 'Authorization': `Bearer ${accessToken}` }}
);

const registrantToken = response.data.registrant_id;

await client.join({
  // ... other params
  tk: registrantToken,
});
```